**Evaluation-driven development for Agent Skills**

An Agent Skill is a set of instructions for Claude, written in a `SKILL.md` file with optional supporting files. When you author one, the evaluations come before any extensive documentation. Writing in this order keeps the Skill aimed at problems that really occur, and it stops you from documenting imagined ones or preparing for requirements that might never appear.

The method has five steps:

1. **Identify gaps.** Give Claude representative tasks with no Skill loaded, and write down the specific failures or missing context.
2. **Create evaluations.** Build three scenarios that test those gaps.
3. **Establish a baseline.** Measure how Claude performs without the Skill.
4. **Write minimal instructions.** Add only enough content to close the gaps and pass the evaluations.
5. **Iterate.** Run the evaluations, compare the results with the baseline, and refine.

The baseline from step 3 is what step 5 compares against, so it has to be measured before the instructions exist in the test. Step 4 is deliberately small: the gaps recorded in step 1 define what belongs in the first draft.

Running the evaluations is your job. There is currently no built-in way to execute Skill evaluations, so developers can create an evaluation system of their own. The effort is justified because evaluations are the source of truth for how effective a Skill is. When you want to know whether a revision helped, the evaluation results answer the question.